The `single-agent-loop` skill in Anthropic's single-agent-loop-kit repository tells Claude to read routes, not only scores, after every change. Claude looks at "Paths that changed" in the `compare.py` output, passing `--exclude` for the main agent and for the agent the change removes, then opens the traces of the tasks that remain. A route that moved is reported with its cost in model calls and tokens, and with whether the unchanged system does the same from rep to rep. If that part of the output is missing because the rows do not record which agents ran, Claude says routes were not checked.